**Q: how do i see which model claude code is on right now**

Run `/status` inside Claude Code:

```
/status
```

It reports the model currently in use, and you can run it at any point in a session. It is a handy check after you have changed something, for example after picking a new model from the `/model` menu, launching a terminal session with a flag like `claude --model claude-opus-5-5`, or setting a default through the `ANTHROPIC_MODEL` environment variable. If it shows a model you did not want, type `/model` to switch immediately.